**Our service calls the Claude API over raw HTTP, with no SDK. When a long report gets cut off, can we pick it up ourselves?**

Yes. Resumable Messages, a beta feature of the Claude API, works without the SDK's automatic resuming. It lets one assistant turn span several requests, and your code drives it in two parts. First, send a request that turns the feature on, with the `resumption-2026-10-08` beta header and `"resumption": {"type": "enabled"}`. When the response pauses, it can carry a resumption token, a value that lets Claude continue from the stopping point. Second, send back the token of each paused response, together with the complete blocks so far, until the turn ends. The feature is meant for long responses, so a short one might not get a token.